**Q: Zoom's React sample has no `useEffect`, so I take it the SDK does the cleanup itself. Is that right, and is anything risky if I render on the server?**

That is right. The `zoom-meeting-sdk-web` skill, in the partner-built Zoom plugin from the anthropics/knowledge-work-plugins repository, notes that Zoom's official React sample uses no React lifecycle hooks such as `useEffect`. Cleanup is handled by the `leaveOnPageUnload` option of the Zoom Meeting SDK for Web, which the sample sets to `true` in `ZoomMtg.init`.

Server rendering does have a warning attached. The sample calls `preLoadWasm()` at the top level of the module, and the skill flags that as a module-scope side effect that may cause issues with server-side rendering (SSR):

```tsx
// Preload at module level (outside component)
ZoomMtg.preLoadWasm();
ZoomMtg.prepareWebSDK();
```